**Restore finished, servers healthy, Helm red. Who's right?**

*Kubernetes, self-hosted Claude Managed Agents. I thought ready servers meant a successful release.*

Both can be right. After the servers start, a Job checks each environment's key against the database. A key created after your backup is absent from the restored database, so that Job fails and `helm upgrade` fails with it. To confirm, set `$server` to the server's Deployment name in a second terminal, rerun the server's `helm upgrade`, and read the Job's log while Helm waits:

```bash
server=$(kubectl -n cma-server get deployment -l anthropic.com/role=server -o jsonpath='{.items[*].metadata.name}')
kubectl -n cma-server logs job/$server-environment-<environment-name>
```

The environment name comes from `environments` in your server values file.